When you sign in to a Claude Code terminal session with your claude.ai account, the plugins enabled for that account are synced to your machine. They land in the folder `~/.claude/plugins/synced/`, and each one loads as `<name>@synced`. No opt-in is needed for this. The setting behind the download is `syncClaudeAiPlugins`, which needs Claude Code v2.1.273 or later. Leaving that key unset keeps the sync running, a value of `true` changes nothing, and `false` stops it.